**My Claude Code scheduled task installs packages fine but can't reach our own service. I'm on the Default environment. Is the internet off or on?**

It's partly on. The **Default** cloud environment uses **Limited** network access with **Allow package managers** checked. Runs can reach the default allowlist, which covers package registries, cloud provider APIs, container registries, and common development domains. That explains why your installs succeed. When a cloud scheduled task has to contact your own services directly, or any domain outside that list, edit the environment's network access before you run it. If you'd rather use a separate environment, create that one first and then select it for the task. These tasks are in research preview.